Four models (haiku, sonnet, opus and fable) and an effort range running from low up to max are the options weighed for each subagent in coding, design and marketing work. Fields covered include software, UI/UX, graphic, video, motion, 3D and social. In the Abo Fles plugin from the Claude marketplace, the listing assigns this selection to the component named `abofles`.